A sheet-music app sends photos of printed scores to Claude and asks where each rehearsal mark sits. For cover thumbnails, the developer doesn't mind if Claude shrinks a large picture. For score pages, a refusal would be better than positions measured on a smaller copy.

The Claude Messages API offers this choice through `transformations`, an optional field on an image content block. Its `oversized_image` key decides what happens when an image is larger than the model's limits. With `"downsize"`, Claude resizes the image automatically; this is also the behavior when the field is left out. With `"error"`, the API rejects the request with a 400 `invalid_request_error` instead of resizing.

```json
{
  "type": "image",
  "source": { "type": "base64", "media_type": "image/png", "data": "..." },
  "transformations": { "oversized_image": "error" }
}
```

Score pages get this marking, and cover thumbnails need no field at all.